**Sending a user's yes or no back to Claude in the Claude Agent SDK**

After a user decides on a tool call that Claude wants to make, the application reports the decision as either an allow or a deny. A yes travels with the tool's input, and a no travels with a message. In TypeScript the yes is `{ behavior: "allow", updatedInput }` and the no is `{ behavior: "deny", message }`. Python code expresses the same pair as `PermissionResultAllow(updated_input=...)` and `PermissionResultDeny(message=...)`. These are the two response types of the approval callback named `canUseTool` in TypeScript and `can_use_tool` in Python.